A learning advisor at an aid agency has years of program evidence that nobody has had time to read together. When she asks for an AI tool, her manager assumes it would only make current tasks a little quicker.

Nayid Orozco, AI Solutions and Delivery Manager at the humanitarian organization Prosper Global, made a different case in Anthropic's "Claude for Nonprofits" Q&A. Orozco said that many sectors debate whether AI competes with people or speeds up existing work, but that in humanitarian work AI "lets us do things we simply could not do before or were never going to be resourced to do."

Orozco's example matches the advisor's backlog: synthesizing and drawing insight from large bodies of evidence used to be out of reach in most cases, and Claude puts it within reach at humanitarian speed. Orozco said this lets Prosper Global take a real step toward being a learning organization.